**Trying to pull `betaTool` and `betaZodTool` from one line at the top of my file. Where does each one actually come from in Anthropic's TypeScript SDK?**

They live at separate paths under `@anthropic-ai/sdk/helpers/beta/`, and the client has its own import:

```typescript
// Client
import Anthropic from "@anthropic-ai/sdk";

// Zod-based tools
import { betaZodTool } from "@anthropic-ai/sdk/helpers/beta/zod";
import { z } from "zod";

// JSON Schema-based tools
import { betaTool } from "@anthropic-ai/sdk/helpers/beta/json-schema";
```

Both helpers define tools for the tool runner, the beta feature that executes tools when Claude calls them. The `zod` path goes together with `z` from the `zod` package, version 3.25.0 or higher, and is the recommended route. The `json-schema` path works without Zod, though Claude's input to a `betaTool()` tool is not validated at runtime, so any needed checks belong in the tool's `run` function.